**Limits of the sensitive-content check in Claude Tag**

Claude Tag's sensitive-content check screens results from personal connectors, the tools on a member's own claude.ai account, before they post directly to a Slack channel. It is a screen, not a guarantee. It also doesn't consider whether other people in the channel have the same access as the person who asked. For sensitive topics, a member should choose **Allow with review**, which shows every result before it posts, and use judgment about what they bring into a shared channel.